**A conversation: inheriting an EFS Terraform directory**

An engineer takes over the directory that manages an Amazon S3 bucket for Enterprise Frontier Safeguards (EFS) and asks a colleague for help.

*"My apply stopped and printed `anthropic-efs:acme-org:uprof_011CZkZCu8hGbp5mYRQgUmz9`. Did I break something?"*

No, nothing was changed. That string is the external ID kept in `terraform_data.first_external_id`, a resource that exists only in state. The organization id follows the first colon and the user profile ID follows the second, so rerun with `organization_id=acme-org` and that `user_profile_id`. Had there been no second colon, you would leave `user_profile_id` out.

*"Could I force my values instead?"*

Adding `-replace=terraform_data.first_external_id` does that, but it renames the roles. The five retained-data roles (`ingest`, `read`, `maintenance`, `media-erasure`, `verify`) are named `anthropic-efs-${local.role_digest}-${each.key}` by one `aws_iam_role.anthropic` resource looping over `local.roles`, and the digest depends on those ids. Once "Test setup" has passed, Anthropic would lose access to the bucket.

*"Where else does the external ID matter?"*

In each role's trust policy. `AnthropicRolesAssumeWithExternalIdAndPurpose` requires `sts:ExternalId` to equal it. The caller must also belong to Anthropic's AWS organization, match `anthropic-storage-broker-*` in Anthropic's account, and present a source identity listed for that role. `AnthropicRolesNameTheirPurpose`, which allows `sts:SetSourceIdentity`, omits only the external ID test.

*"Now it complains about regions."*

Your provider's region differs from the `region` variable, and again nothing changed. Set `AWS_REGION` and `region` to the region applied earlier. The Console command's region is for a first apply, with `us-east-1` recommended when no command exists.

*"May I deploy the published `customer-bucket-setup.tf`?"*

That copy is for review. Only the file from the Claude Console gets run.